**Changing effort in Claude Code without losing cached context**

To raise or lower effort mid-session and still read earlier conversation from the prompt cache, a Claude Code user on an API key or Claude subscription needs one of certain models. On them the change takes effect with no question asked, and the cache survives by default. The next request still misses the cache completely if the organization has a HIPAA configuration or if `CLAUDE_CODE_DISABLE_EXPERIMENTAL_BETAS` is set. The models are Haiku 5.5, Sonnet 5.5 and later, Opus 5.5 and later, and Fable 5.1 and later.